# Decision guide: serve a Claude Code marketplace from a URL or from a git repository

A marketplace is a catalog that Claude Code installs plugins from, and each entry in it has a `source` that says where the plugin's files are. The way users add the marketplace determines which kinds of `source` work.

**If users add a direct URL such as `https://example.com/marketplace.json`.** Claude Code downloads that one file and nothing else from the server. A relative `source` such as `./plugins/my-plugin` then names a directory that was never fetched. Two failures follow:

- A new install stops with `its marketplace entry path does not stay inside the marketplace directory`.
- A plugin that was already installed fails to load with `Plugin source path refused`.

Keep the URL only if every entry can have a source that Claude Code is able to fetch on its own. A GitHub repository is one such source:

```json
{ "name": "my-plugin", "source": { "source": "github", "repo": "owner/repo" } }
```

**If users add a git repository URL.** For a git source, Claude Code clones the whole repository, so `./plugins/my-plugin` exists locally and resolves. Choose this when the plugins live beside the marketplace file and you want to keep relative paths. Users have to add the marketplace with the repository URL, so tell them which address to use.

| Your situation | What to do |
| :- | :- |
| Entries use relative paths and you want to keep them | Host the marketplace in git and share the repository URL |
| Users add the `marketplace.json` URL | Give each entry an independently fetchable source, such as GitHub |
| Users report either message above | Apply one of the two fixes |